**I generated the certificate authority for the self-hosted Claude Managed Agents egress gateway. I figured I'd leave `egress-ca.key` on my admin machine as a spare copy. Good idea?**

No, delete it. `egress-ca.key` is the private key of the certificate authority for `cma-egress`, the proxy between your sandboxes and the internet. Whoever has that key can pose as any website to your sandboxes.

In the Kubernetes install, the file is loaded into the TLS Secret `cma-egress-ca` in the `cma` namespace. Remove the file once you have run the commands that create the certificate authority, its Secret and ConfigMap, and the gateway key. The matching certificate, `egress-ca.crt`, is valid for 825 days, so plan for its renewal.